**Stopping a Claude stream halfway in Rust**

*My chat app has a Stop button, and I've been hunting through the Anthropic Rust SDK for some cancel or abort method on the stream. What am I supposed to call?*

Just drop it. In the Anthropic Rust SDK (beta), dropping a stream cancels it, and the same holds for any other request that hasn't finished yet, streamed or not. For your Stop button, leave the event loop and drop the stream value:

```rust
let mut stream = client.messages().create_stream(params).accumulate().await?;
while let Some(event) = stream.try_next().await? {
    if user_pressed_stop() {
        break;
    }
    if let Some(text) = event.text_delta() {
        print!("{text}");
    }
}
drop(stream);
```

In this snippet, `user_pressed_stop()` stands for your own application's check, and `drop` is the standard Rust function.